After checking SDK logs, enabling debug output, verifying the SDK version and reviewing a working example, a developer with a lingering Zoom Windows Meeting SDK problem has one listed option left. The troubleshooting checklist in the partner-built Zoom plugin, from the anthropics/knowledge-work-plugins repository on GitHub, ends its five fallback steps by directing the developer to https://devforum.zoom.us/, the address of the Zoom Developer Forums.